**Where to look first, and what comes next**

A new systems administrator at a school district, Hana, has been asked why Word closed on a teacher's Windows laptop during a Claude for M365 session. She has been opening logs at random and getting nowhere.

Claude for M365 works inside the Office app, and Windows, Office, and Claude each keep a record. Hana checks them in this order:

1. The user's report, especially the time, plus the downloaded chat transcript.
2. Reliability Monitor, a daily timeline of crashes and hangs.
3. Event Viewer, which separates a crash from a hang.
4. Windows Error Reporting files, one report per crash or hang.
5. The Office Telemetry Log, which stays off until an admin enables it.
6. The OpenTelemetry collector, which can hold traces of each Claude turn.

The Windows and Office records, items 2 through 5, exist on Windows only.